Two kinds of Claude traffic run through a Rust fantasy-football app. Quick lineup tips should fail fast so the screen can show a fallback, while the weekly league recap is worth several more tries. The SDK's default of up to two retries suits neither.

`max_retries()` in the Anthropic Rust SDK, currently in beta, sets the retry count at two levels. On the client builder it becomes the default for all requests, and a value of `0` disables retries. Chained onto a single call before `.await`, it configures that one request:

```rust
// Lineup tips: no retries by default
let client = ClientBuilder::from_env().max_retries(0).build()?;

// Weekly recap: up to five retries for this request
let recap = client.messages().create(params).max_retries(5).await?;
```

One client can therefore serve both features, with the recap call carrying its own setting.